**From a research agent's symptoms to the right context strategy**

Consider an agent on Anthropic's API that reads a document corpus, takes notes and extends its findings over several sessions. It naturally runs into three distinct context problems. Its document reads are bulky, and the matching strategy is tool-result clearing. Its analytical conversations run long, which calls for compaction into a summary. Its knowledge has to last from one session to the next, and that need points to memory. Diagnosing which problem a workload actually has tells the developer which of the three to apply.